**Calling Approve Spend Limit Increase Request with curl**

The Approve Spend Limit Increase Request endpoint of the Claude API takes the request's ID in the URL path and the new per-user limit in a JSON body. This curl command approves a pending request with a monthly limit of `"50000"` minor units:

```bash
curl https://api.anthropic.com/v1/organizations/spend_limit_increase_requests/$SPEND_LIMIT_INCREASE_REQUEST_ID/approve \
    -H 'Content-Type: application/json' \
    -H 'anthropic-version: 2026-10-21' \
    -H "Authorization: Bearer $ANTHROPIC_API_KEY" \
    -d '{
          "amount": "50000",
          "period": "monthly"
        }'
```

The call writes the limit for the requester and sets the request's status to `approved`.